# Moving a plugin out of a shared repository setup

Andre is lifting a plugin out of his company's monorepo to submit it to the Claude plugin directory. The organization has Verified status, and the MCP server runs through `npx`. The folder came along with two lockfiles, a `workspaces` setting and test tools from an internal registry.

To pin npm packages with a lockfile, the committed `package-lock.json` must:

- take every package, development packages included, from the public npm registry with one sha512 hash
- be under 2 MiB and have no Git conflict marks
- be the only lockfile, in version 2 or 3, and match `package.json`
- come with no `workspaces`, `bundleDependencies`, `node_modules` or settings file such as `.npmrc` beside it

Andre drops the internal tools, the second lockfile and the workspace setting, then regenerates `package-lock.json` and validates in the developer portal.